**The JWT that Claude Tag sends to a gateway**

Claude Tag authenticates to a gateway (a service you run between Claude and your internal systems) with a JSON Web Token, or JWT, placed in the `Authorization: Bearer` header of every request. One token is reused for a session's requests for about five minutes, or until the gateway answers 401 to it. For that reason, a repeated `jti` claim must not be treated as a replay. A busy session can also use many tokens at the same time.